**Q: First week with the Claude API. Every caching example I find edits nested content blocks. Is there a request-level switch?**

Yes. Pass `cache_control` at the top level of `messages.create()`, as a request parameter and not inside a block:

```json
"cache_control": {"type": "ephemeral"}
```

The Claude API then places the breakpoint, the point up to which the prompt is cached, on the last cacheable block for you. This is the simplest way to enable prompt caching, and it suits requests that don't need fine-grained placement.

Explicit block-level markers remain the choice when position matters. If many requests share a large preamble and differ in the final question, put the marker at the end of the shared part.